**Researching a big codebase without filling the Claude Code context**

*Whenever I ask Claude Code to investigate something across lots of files, my context balloons. How do people avoid that?*

Hand the research to a subagent. In Claude Code, every file Claude reads in the main conversation adds to your context window. A subagent works in a separate context window of its own, so the contents of the files it opens stay there. What comes back to your conversation is only the subagent's summary and a small metadata trailer.

As an illustration, in one example session a subagent used 9,890 tokens in its own window while its summary added 420 tokens to the main one. Those figures are representative, and real counts vary with file lengths and setup.